**Someone told me self-hosting makes Claude Managed Agents skills ZDR-eligible across the board. True?**

That overstates it. Skills in Claude Managed Agents (beta) are not eligible for zero data retention (ZDR). There is a single exception, and it has two parts: the Managed Agents deployment is self-hosted, and it falls under Legacy ZDR. Self-hosting alone isn't the stated condition.

Keep in mind how sessions store data too. A Managed Agents session is a stateful resource, and its transcript persists until you delete it. That applies to sessions whose agents use skills, so removing a transcript is an action that you take.